An explicit `(OI)(CI)` access control entry (ACE) for a security identifier (SID) named `srt-sandbox` may turn up on a Windows path while sandboxing is in use. A DENY entry comes from a `denyRead` or `denyWrite` setting, while an ALLOW entry comes from `allowRead` or `allowWrite`. Such entries are additive and stay until `reset()` takes them away. They are how Anthropic Sandbox Runtime (srt) enforces filesystem restrictions on Windows.